# X12 837 and FHIR claims compared in the fraud-detection skill

The fraud-detection skill in anthropics/healthcare loads every payer's claims into one canonical schema, defined in `claims-schema.sql` under `${CLAUDE_PLUGIN_ROOT}/skills/fraud-detection/`. Its six tables are `claims`, `claim_lines`, `claim_dx`, `members`, `enrollment` and `inpatient_stays`, and the skill's `LOAD-CLAIMS.md` guide has Claude read the file before anything else. Most payer data reaches these tables through a SQL converter, `ingest.sql`. Two formats need a JavaScript converter, `ingest.js`, instead: X12 837 claim files and FHIR `Claim` resources.

| | X12 837 | FHIR |
|---|---|---|
| What the user says | "We get 837 files from the clearinghouse" | "We have a FHIR server / Claim resources" |
| What Claude requests | One recent 837P or 837I file | Base URL and a bearer token, or an ndjson export |
| First look | `head -c 50k file.x12` | `head -n 5 *.ndjson` piped to `jq` |
| Claim level | Loop 2300 goes to `claims` | `Claim.provider` fills `billing_npi` |
| Service lines | Loop 2400 SV1/SV2 goes to `claim_lines` | `Claim.item[]` becomes the lines |
| Diagnoses | HI goes to `claim_dx` | `Claim.diagnosis[]` becomes the diagnoses |

In an 837 file Claude looks first at the ISA/GS/ST envelope and then at the claim, line and diagnosis loops. For a FHIR export the full inspection command is:

```
head -n 5 *.ndjson | jq '.resourceType, .item[0], .diagnosis[0]'
```

The SQL route looks different. A database table is loaded with `INSERT INTO claims SELECT their_col AS claim_id, … FROM src.schema.table`, and CSV or Parquet with `CREATE TABLE claims AS SELECT … FROM read_csv('<glob>', …)`. Whichever converter is used, it sits in the payer's `ingest/<payer>/` folder and writes to the same place, `~/.claude/data/healthcare/fraud-detection/data-cache/corpus.duckdb`, after `claims-schema.sql` has been applied there to create correctly typed tables.